**Can a Claude Opus model or Claude Fable 5.1 act as advisor when Claude Fable 5.2 is the executor? I thought the advisor tool took any model I liked.**

No. The advisor tool pairs an executor model with an advisor model, which you name in the advisor's `model` setting. Once the executor is Claude Fable 5.2, only two values work there: `claude-fable-5-2` (Claude Fable 5.2) and `claude-mythos-5-2` (Claude Mythos 5.2). If your configuration names anything else, such as `claude-fable-5-1` or a Claude Opus model, update it as part of the migration; this is one of the breaking changes from Claude Fable 5.1.

Claude Mythos 5.2 is limited to organizations verified through Anthropic's verification programs, such as the Cyber Verification Program. Without that access, set the advisor to `claude-fable-5-2`.